Someone who wants to know about a company's cash, revenue, balances or spend can pose the question and leave the investigation to AI agents, which work from source transactions and live data in the general ledger. This question-and-investigation capability is one of the uses that Claude Marketplace lists for Rillet, an agentic ERP powered by Claude.